People asked to build Claude workflows for their teams need rights, context and company. Admins cover the rights by allowing them to create Skills, and may weigh enabling peer-to-peer Skill sharing among pilot participants. Context comes from a half-hour orientation (30 minutes) covering skills, plugins and the organization's governance model, plus Anthropic's pre-built plugins to start from. A cross-department space, either a Slack channel or a Teams group, lets them trade what is working. Together with recognition for their efforts, this is what Claude Academy's rollout playbook recommends giving champions.